**Archive or delete: which one do I want for a Managed Agents environment we're phasing out? We're on Go.**

That depends on whether any sessions still reference it. The Anthropic Go SDK offers two ways to retire a Claude Managed Agents environment, both under the `client.Beta` namespace.

`client.Beta.Environments.Archive` turns the environment read-only, and sessions that already exist on it continue. `client.Beta.Environments.Delete` has a precondition: it works only if no sessions reference the environment. For a gradual phase-out with sessions still in flight, archive. Reach for delete once nothing points at the environment.

```go
// Sessions still exist: make it read-only
_, err := client.Beta.Environments.Archive(ctx, environment.ID, anthropic.BetaEnvironmentArchiveParams{})

// No sessions reference it: remove it
_, err = client.Beta.Environments.Delete(ctx, environment.ID, anthropic.BetaEnvironmentDeleteParams{})
```

Check `err` after each call.